GC AI offers a web interface and also integrates with tools lawyers already use, through a Microsoft Word plug-in and Google Drive connectivity. A consistent intelligence layer carries the lawyer's company-specific context, playbooks, and prior work product across every surface. Lawyers review the output, check the reasoning, and confirm the relevant legal sources before they finalize advice or documents.